**Troubleshooting NDA triage in Claude Cowork**

These entries concern screening NDAs against a legal playbook. A triage card is the result that Claude writes back to the working folder, and `/review` is the Commercial Legal plugin's playbook review skill.

**I keep supplying the playbook for each NDA.** Save the working folder that holds your playbook and standard mutual template as a project. Both documents are loaded once, and each inbound NDA is run against that same project knowledge.

**The draft doesn't follow our structure or voice.** Drop an example you like into the working folder. Claude matches how it is organized and how it sounds.

**I can't tell which parts of the draft to check first.** Add "flag anything you're not confident about" to the prompt, and begin your review with whatever Claude flags.

**I'm running triage by hand every morning.** Ask Claude to set up a scheduled task, or open **Scheduled** in the sidebar. One example task runs `/review` on weekdays at 9am over files added to NDAs/Intake since the last run.

**An NDA that arrived at noon hasn't been triaged.** With that 9am weekday schedule, the file is picked up on the next run.

**I can't find the signed copy.** The example task sends a cleared NDA to DocuSign for signature and moves the file to NDAs/Processed. The executed copy goes wherever your DocuSign envelope settings already send it, so look there.

**Counsel asks where the exceptions go.** In the same task, each NDA with exceptions gets a triage card in NDAs/Exceptions, and the list is posted to #legal-nda-review in Slack.